**Q: No spend anywhere on my Claude for Government Analytics page. Bug?**

Check which view you have open first. Outside the **Breakdown** tab, the **Analytics** page shows usage for one kind of seat tier at a time, each in its own view: **Anthropic-managed tiers** or **Self-managed tiers**. Of those two, only **Self-managed tiers** shows spend figures and the credit panel. In **Anthropic-managed tiers** you still get usage figures such as requests, input tokens, and output tokens, but no spend.

Because each view covers a single kind of tier, the totals you see in one view leave out usage from the other.